**Shrinking photos before sending them to the Claude API**

Judging whether a bumper is dented does not take a full-resolution photo. The Claude Cookbook's cost optimization guide, published August 9, 2026 with Opus as its default model, reported that a raw claim photo cost ~4,000 tokens and that a 4x downsample was still enough for that question. Image cost on the Claude API scales with pixel area, so resize each image in advance to the lowest resolution that your task can use. A safe starting size, which holds every image to ~1,200 tokens, is 1280×720.